**The strictness parameter for workflow playback**

The strictness parameter is a setting that Anthropic suggests developers consider supporting when they replay recorded demonstrations for Claude computer use. It is included in the context prompt, the text that explains the demonstration to Claude, and has three modes: Strict, Adaptive and Goal-oriented. The May 13, 2026 article "Best practices for computer and browser use with Claude" gives two reasons for it. Not every workflow needs the same level of adherence to the recording, and some workflows are too long, consuming enough input tokens to degrade latency and increase cost.